Multiply 3,000 reasoning tokens by $20 per million and the result is $0.06. A 500-token answer at that same output rate comes to $0.01, and a 2,000-token prompt at the input rate of $4 per million comes to $0.008. Thinking outweighs both other items in this Claude API request because it is the longest part and is billed as output. The USD rates used here are those of Claude Opus 5.5.